Creating or changing a card from Claude corresponds to the tools `klue-cards_create_card` and `klue-cards_update_card`, whose names use the singular "card." Extraction and deletion use the plural, in `klue-cards_extract_cards` and `klue-cards_delete_cards`. Two shorter names, `klue-cards_search` and `klue-cards_fetch`, share the same prefix. These card tools all belong to Klue, the competitive intelligence connector listed in the Claude marketplace.